A graduate student writing about contributor agreements wants to know two things about each one she studies: how far into the future the signer is bound, and what the company promises in exchange. For Anthropic's Claude for Financial Advisors project, both answers sit near the top of the Individual Contributor License Agreement (CLA) v2.2. The signer accepts the terms for Contributions "present and future" submitted to Anthropic, so later submissions fall under the same terms as current ones. In return, Anthropic, PBC says it shall not use those Contributions in a way that is contrary to the public benefit or inconsistent with its bylaws. The bylaws that count are the ones in effect at the time of the Contribution, a timing condition she notes in her comparison table.